A developer on an inventory system for a brewery wants her agent to have the standard tools, apart from one or two. She has started writing out a setting for every tool individually and wonders whether a baseline with exceptions is possible.

The `agent_toolset_20260401` entry in Claude Managed Agents is organised that way. It goes in the `tools` array passed to `client.beta.agents.create` in the TypeScript SDK, and it has two parts:

```typescript
{
  type: "agent_toolset_20260401",
  default_config: { enabled: true, permission_policy: { type: "auto" } },
  configs: [
    { name: "web_fetch", enabled: false },
    { name: "web_search", enabled: false },
  ],
}
```

`default_config` holds the defaults for `enabled` and `permission_policy`. The `configs` array then sets individual tools, each identified by `name`. In this example the toolset is on by default with the `auto` policy, while `web_fetch` and `web_search` are turned off.